Suppose someone deletes a Google service account and later creates a new one with the same email address. An Anthropic federation rule for Claude API access through Workload Identity Federation (WIF) stays protected in that case if it pins the account's numeric unique ID, since Google never reuses those IDs. Look the number up with gcloud:

```bash
gcloud iam service-accounts describe inference-worker@my-project.iam.gserviceaccount.com --format='value(uniqueId)'
```

The whole value goes into `claims.sub` in the rule's `match` block as an exact match. Prefix matching through `subject_prefix` must never be applied to Google tokens.